Integrating single-cell data with scvi-tools calls for batch information at the point where the AnnData object is set up. The scvi-tools skill, found in Anthropic's bio-research plugin, shows the setup call for the scVI model like this:

```python
scvi.model.SCVI.setup_anndata(adata, layer="counts", batch_key="batch")
```

Here `layer="counts"` names the layer holding raw counts, and the batch information is supplied by the last argument, `batch_key`.